# Questions and answers: Claude Desktop behind an inference gateway

These answers cover third-party (3P) deployments of Claude Desktop that send model requests through a gateway.

**The connection test says the device did not present a certificate the gateway accepts. Is the model name wrong?**
The message says nothing about the model. It means the gateway requires a TLS client certificate that the device does not have, so the connection could not be tested. Claude Desktop v1.52386.0 (2026-09-10) introduced this wording; earlier, the same situation was reported as the model being rejected.

**Would the old client-certificate fallback setting help?**
Not on releases from 1.49585.0 on, which do not read it because the app presents client certificates natively. v1.52386.0 deprecated that undocumented setting. Deployments that kept it continued to work unchanged, with an in-app warning scheduled from November 3, 2026 and acceptance ending November 17, 2026. Remove it after all devices reach 1.49585.0 or later.

**Where do the descriptions in the model picker come from?**
For deployments that discover models from the gateway, v1.49585.0 (2026-09-08) added each model's gateway-supplied description to the picker.

**Did tool search become a default for gateways?**
No. v1.49585.0 stopped suppressing Claude Code's experimental features only for Claude API, Google Vertex AI, Amazon Bedrock, and Bedrock Mantle deployments with no custom base URL. Tool search turned on by default there (on Vertex AI, with Claude 4.5 and newer models), and `toolSearchEnabled` was no longer needed. Gateway and Foundry deployments were unchanged, as were those four providers behind a custom base URL.